Tomasz leads a team restructuring a logistics assistant. Partway through planning, the coding agent helping him halts and reports that one multi-agent workflow has no test covering it. He wants to know whether it can simply carry on.

The agent is following the fold step of Anthropic's single-agent-loop-kit, where a fold moves a subagent's work into the main agent. Before a fold, the step reads the "Break map" in `PLAN.md` for the rows this kind of change can cause. If a chain of agents or a break touched by the change has no eval task, it stops and says so.

The two gaps are handled differently. A chain needs its task before the change. A gap in the break map is Tomasz's call, under "No change without a task on its chains" in `SKILL.md`. The kit's reasoning: a change measured on an eval that cannot see its chains has not been measured.